**Once something is already in BusyCal, how can Claude change it through the plugin? Editing, rescheduling, ticking off, deleting?**

The BusyCal plugin for Claude splits these tools by item type. Events have three: `update_event`, `move_event` and `delete_event`. Tasks have five: `update_task`, `defer_task`, `complete_task`, `uncomplete_task` and `delete_task`. Both events and tasks therefore have an update tool and a delete tool. Moving is listed for events, while deferring, completing and uncompleting are listed for tasks. These changes are made through BusyCal on your Mac.